`browserExternalPageTools` and `disableBrowserExternalNavigation` are two managed settings for browsing in the Claude Code desktop app, and they differ in who is restricted. `browserExternalPageTools` keeps Claude's tools off external pages while people can still open external sites themselves:

```json
{
  "browserExternalPageTools": "disabled"
}
```

`disableBrowserExternalNavigation` goes further and blocks external browsing for people and Claude alike. An organization that wants to restrict only Claude sets the first key instead of the second. The terminal CLI ignores both.